**Parameter-level rules for MCP tools in Claude Code settings**

`mcp__github__create_pull_request(repo:acme*)` is an example of a Claude Code permission rule that targets one parameter of an MCP (Model Context Protocol) tool. The rule names the tool, then gives the parameter `repo` and the pattern `acme*` in parentheses. Claude Code 2.1.352 (December 17, 2026) added support for this form in settings files, for deny rules and ask rules.

```
mcp__github__create_pull_request(repo:acme*)
```